**Decision guide: four setup problems in a Zoom Video SDK Flutter app**

The Zoom plugin for Claude, a partner-built plugin in Anthropic's knowledge-work-plugins repository, includes a Flutter setup guide for the Zoom Video SDK. It gives a response for each situation below.

**Is Flutter missing from PATH in your Windows shell?** Use the full path to `flutter.bat` for all commands. Flutter should already be installed and verified before any SDK work begins: clone it with `git clone https://github.com/flutter/flutter.git -b stable --depth 1 <install path>`, then check it with `flutter.bat --version` and `flutter.bat doctor -v`.

**Does the Android Java compile stop with `ZoomVideoSDKDelegate not found`?** Add the five Zoom Android artifacts to the app module's dependencies. The guide lists all of them at version 2.3.10.

```kotlin
dependencies {
  implementation("us.zoom.videosdk:zoomvideosdk-core:2.3.10")
  implementation("us.zoom.videosdk:zoomvideosdk-videoeffects:2.3.10")
  implementation("us.zoom.videosdk:zoomvideosdk-annotation:2.3.10")
  implementation("us.zoom.videosdk:zoomvideosdk-whiteboard:2.3.10")
  implementation("us.zoom.videosdk:zoomvideosdk-broadcast-streaming:2.3.10")
}
```

**Is emulator startup unstable?** Move to a real phone, since a physical Android device is what the guide recommends. With ADB (Android Debug Bridge), pair using the values shown in Wireless debugging, connect on the mDNS connect port, and list the devices.

```bash
adb pair <ip:pair-port> <pair-code>
adb connect <ip:connect-port>
adb devices -l
```

**Does initialization fail without a clear error string?** The call in question is this one:

```dart
final zoom = ZoomVideoSdk();
await zoom.initSdk(InitConfig(
  domain: 'zoom.us',
  enableLog: true,
));
```

Wrap `initSdk` in `PlatformException` handling and write the exception's `code`, `message` and `details` to the UI logs.